Priya runs lifecycle marketing for a meal-kit company, and her team's messaging lives in Braze. Most Mondays her director asks how things are trending, and she would like to put those questions to Claude instead of assembling answers by hand.

The Braze connector fits her role. A connector gives Claude access to another product's tools, and this one is listed in the Claude marketplace at claude.com/marketplace/plugins/braze. Its intended users are Braze marketers, and the listing names three uses: answering questions, analyzing trends, and providing insights. Priya's Monday request falls under the first two. To set it up, she opens the Braze listing in the Claude marketplace and selects "Add to Claude", which opens in a new tab.